**Q: The Zoom Plugin has both a SCIM2 reference file and an examples folder. I figure the reference is where I confirm path names, and the examples show how to put calls together. Have I got that straight?**

You have. In the Zoom Plugin for Claude, in Anthropic's knowledge-work-plugins repository, the file `skills/rest-api/references/scim2.md` is meant for endpoint discovery and inventory: finding which Zoom SCIM2 API operations exist, with their methods and paths. The rest-api skill's `examples/` directory, which the reference points to as `../examples/`, is for orchestration patterns. The reference says explicitly that the examples are not the canonical source of path names, so confirm a path such as `/scim2/Users/{userId}` in `scim2.md` and not in example code.